For a car-rental fleet assistant, a developer planned to hand each helper its own login: one for the agent that reads vehicle telematics, another for the agent that books repairs. There seemed to be no place to attach credentials helper by helper.

Claude Managed Agents (beta) splits the two concerns in a multiagent session. MCP servers and tools are agent-scoped, so each agent definition declares its own. Vault credentials are session-scoped: the `vault_ids` passed at session creation apply to every thread, a thread being the isolated event stream that each agent runs in.

The telematics server goes in one definition and the repairs server in the other. The session must then include a vault credential for both, since every MCP server used by any agent needs one to authenticate. In Python:

```python
session = client.beta.sessions.create(
    agent=lead_agent.id,
    environment_id=environment.id,
    vault_ids=[vault.id],
)
```